**Removing model access while keeping the account**

Sometimes a person in a Claude for Government organization should stop using Claude models but still keep their account, and still reach the admin portal if their role allows it. Taking them off their seat tier does exactly this. An Owner can make the change for Users and Owners, though not for a Primary Owner. The option is **Unassigned**, found alongside the other tiers in the **Seat tier** dropdown on the user's card.